**Q: Our GitHub org spins up new repos every week. I assume I'll need to edit our Claude Tag bundle each time one appears?**

You don't have to. When you add repositories to a bundle (**Add** under **What's in it**, then **Repository**), select the **Every repository in** option for the GitHub account instead of individual repositories. It grants every repository in that account's Claude GitHub App installation, including ones added later.

This option has an extra step: after you click **Add**, confirm with **Connect all**. Consider the access level before choosing it, because **Every repository in** is always **Read and write**. If some repositories should stay read-only for Claude, grant repositories individually instead.